**Q: If I plan a trip through the AUTONOMAD plugin in Claude, I assume I still end up paying the airline, the hotel and the tour company one at a time?**

No. According to AUTONOMAD's listing in the Claude marketplace, the pieces are booked together. You tell Claude the trip you want, and AUTONOMAD finds real flights, hotels and tours to match. After you have picked the ones you like, Claude gives you one link that books all of them with a single payment. The listing states the point plainly: "No booking each piece separately."